Reading process history, setting up a connection, locating tags, editing them, naming them and writing values into them are six jobs that each have their own skill in one Claude marketplace plugin. In that order, the skills are `analyze-history`, `connect`, `find-tags`, `manage-tags`, `tag-naming` and `write-values`. Alongside them ships a component named Historian, which the marketplace listing flags as sending data to another service. The plugin that bundles them is Timebase Historian.